**Q: Chasing outside firms for updates eats my Mondays. Can the Claude for Legal litigation plugin write those emails?**

It can draft them. The litigation-legal plugin in Anthropic's anthropics/claude-for-legal repository has a command for weekly status-request emails to outside counsel (OC) across your portfolio:

```
/litigation-legal:oc-status
```

Where the drafts land depends on your setup. If a Gmail MCP server is available in your environment and authenticated, the command creates Gmail drafts. Otherwise it falls back to markdown drafts saved at `oc-status/[YYYY-MM-DD]/[slug].md`, which you send manually. The Gmail MCP server is not bundled with the plugin, so it has to be configured separately.